**Trusted device and two-step verification activity types**

`trusted_device_enrolled` is a Claude Compliance API activity type recording that a device was enrolled as trusted for a user's account; a trusted device can be used to confirm the user's identity for sensitive actions. `trusted_device_revoked` records its removal from the account, and `trusted_device_credential_rotated` records that the device's identity-verification credential was rotated to a new key. `two_step_verification_method_added` and `two_step_verification_method_removed` track two-step verification methods on a user's account. They are all accepted by `activity_types[]` on `GET /v1/compliance/activities`.

```
GET /v1/compliance/activities?activity_types[]=trusted_device_enrolled
```